**A Claude Code warning cites a `claude-settings-<hash>.json` file you can't find**

If a permission warning on stderr points in parentheses to `claude-settings-<hash>.json` and no such file is on disk, the rule came from JSON passed inline to `--settings`, and that JSON is what needs editing. Other origins shown in those parentheses include a settings file such as `.claude/settings.json` and the `--allowed-tools` flag. Claude Code identifies the rule and its origin this way when, in non-interactive mode with text output, it warns that a `Bash` allow rule "has a wildcard before the rest of the command".